# Letter to a new teammate: why our protocol helper searches before it fetches

Welcome aboard. You asked why our Claude API assistant, which answers questions about networking protocols, declares two web tools when one might seem enough. Here is the `tools` array from its request:

```json
{
  "tools": [
    { "type": "web_search_20260209", "name": "web_search" },
    { "type": "web_fetch_20260209", "name": "web_fetch" }
  ]
}
```

Our users ask things like which clause of a specification defines retry behavior. Answers of that sort sit deep in long-form content such as specifications, documentation pages and articles, and a search snippet, the short excerpt shown with each result, cannot fully capture them. Web fetch retrieves the complete page, which is what allows Claude to cite the specific passage.

Fetching has to start from somewhere, and that is the job of search. It surfaces candidate URLs, Claude inspects their snippets, and only the two or three results that look relevant get fetched. We are spared from retrieving every hit up front. The pattern is called cite-then-fetch.

You will meet the same shape in other agents on Claude Platform. Anthropic-provided tools are designed to work together, and the common patterns match a tool that discovers or gathers with one that processes or acts. Web search with code execution makes a research agent, and the text editor with bash makes a coding agent. Treat all of these as starting points. If our assistant someday needs to compute over what it reads, we can mix another tool into the same array.